**Chat and session tags for chargeback**

Chat and session tags fit a Claude Enterprise organization that passes costs on to departments or clients and has some of their work outside claude.ai projects. The tags label chats and Claude Code or Cowork sessions, and the Usage and Cost Analytics API can count them together with projects. Eligible organizations have this in beta. When only project tags should be counted, the right choice is a report by project tag.